**Changing scopes replaces the earlier connection**

Consider a customer who first approved `billing:attribution` alone and later approves `billing:attribution offline_access` for the same user profile. Once the app exchanges the new code, Claude Platform OAuth (a Beta Service) replaces the first connection and revokes its tokens, including the access token still in use. The same revocation follows an unlink by either the app or the customer, the archiving of the workspace where the tokens run, or a call to the revocation endpoint with one of the connection's tokens.